**I meant to give my Claude Managed Agents session fifty dollars, wrote `"amount": "50"`, and it paused almost at once. What happened?**

You gave it fifty cents. In a session budget, `max_list_cost.amount` counts cents, so `"50"` is $0.50, `"500"` is $5, and fifty dollars is `"5000"`:

```json
{"type": "limit", "max_list_cost": {"amount": "5000", "currency": "USD"}}
```

The format has a few strict rules. The value must be an integer string, greater than zero, with no leading zeros. Writing dollars as a decimal doesn't work, since a form like `"25.00"` is rejected. The field is a string and not a JSON number so that float rounding is never applied to the amount.